**Retrieve a Message Batch: method, path and return value**

Retrieve a Message Batch is an endpoint of the Message Batches API, which is part of the Claude API. It uses the HTTP `GET` method on a path that ends with the ID of the batch:

```
GET /v1/messages/batches/{message_batch_id}
```

A call to this endpoint returns a `MessageBatch` object for the batch whose ID replaces the `{message_batch_id}` placeholder.